**The HIPAA configuration has a minimum Claude Desktop version**

An older Claude Desktop installation can fall below the minimum version that the HIPAA configuration requires. This matters to IT administrators at Claude Enterprise organizations whose members run Cowork locally on managed macOS or Windows computers. The remedy is to bring Claude Desktop up to date on the affected machine. A member whose app is too old for the configuration sees the message "Update required".